Rafael is writing a script that records what Claude Code asked each tool to do and what came back. A `PostToolUse` hook, which runs after a tool completes, receives both: `tool_input` holds the arguments sent and `tool_response` holds the result. Their exact schemas depend on the tool. A `Write` call delivers this:

```json
{
  "session_id": "abc123",
  "transcript_path": "/Users/.../.claude/projects/.../00893aaf-19fa-41d2-8238-13269b9b3ca0.jsonl",
  "cwd": "/Users/...",
  "permission_mode": "default",
  "hook_event_name": "PostToolUse",
  "tool_name": "Write",
  "tool_input": {
    "file_path": "/path/to/file.txt",
    "content": "file content"
  },
  "tool_response": {
    "filePath": "/path/to/file.txt",
    "type": "create"
  },
  "tool_use_id": "toolu_01ABC123...",
  "duration_ms": 12
}
```

His parser shouldn't assume `tool_response` is always an object. For a failed call it is the error text as a string, which matters because `PostToolUse` hooks from managed settings also run after some failed calls in the main conversation. For an MCP tool, the input carries the `mcp_server` object as well.